**Overview page: Summary and "Who's using Claude?"**

The Overview page of usage analytics for Claude Team and Enterprise plans includes a Summary with three figures: weekly active members, PRs (pull requests) created in Code, and sessions in Cowork. The section titled "Who's using Claude?" covers active members and assigned seats, groups, and members. On the Active members and assigned seats chart, a dropdown filters the data by product, and Claude Design is one of the choices.